**State Handle Hijacking and client-side MCP security topics**

State Handle Hijacking is a Model Context Protocol (MCP) security topic that matters most for servers whose tools return state handles. Mix-Up Attacks, OAuth Authorization URL Validation, and Server-Side Request Forgery are three other topics, and they matter most to people who build an MCP client, the party that acts as an OAuth client on behalf of a user.